A developer building an assistant for a desktop photo organizer answers Claude's request to see the screen with a string: the path of a saved file. That gives Claude text where it needs a picture.

The `screenshot` action of the Claude Platform computer use tool (`computer_toolset_20260801`) is answered with an image block rather than text. The `content` of the `tool_result`, the block that replies to Claude's call, is a list holding that image. In Python:

```python
def capture_screenshot(png_base64):
    return [
        {
            "type": "image",
            "source": {
                "type": "base64",
                "media_type": "image/png",
                "data": png_base64,
            },
        }
    ]
```

Here `png_base64` is the captured PNG, base64-encoded by the developer's own code. The returned list becomes the result's `content` as is. The image must already fit the model's image size limits, because the Claude API rejects an oversized `tool_result` image with a validation error and does not downscale it.